A data engineer is designing a table to hold records of her colleagues' work sessions with Claude. Before choosing columns, she wants to know what a record contains, and in particular whether it shows more than the words typed back and forth.

In Claude's Compliance API, each session record for Claude Cowork or Claude Code carries two kinds of data: session content and session metadata. Metadata covers identifiers and timestamps. Session content, as Anthropic described it on August 11, 2026, has three parts:

- prompts and responses
- tool calls content, for both web and MCP tool calls
- skills and artifacts content captured as transcript text

The record thus goes beyond the dialogue itself. The engineer should plan for skills and artifacts content to appear in text form within the transcript.